**SEP-2106 and wire-format compatibility**

SEP-2106 is a Final, Standards Track proposal for the Model Context Protocol (MCP), created 2026-01-06. It loosens three tool fields, `inputSchema`, `outputSchema` and `structuredContent`, so that they better support JSON Schema 2020-12. The proposal calls the change wire-format backward compatible and adds a caveat: the outcome of a version mismatch depends on its direction, meaning whether the client or the server is the older side. SEP-2106 is kept as a historical record of the accepted design, so the current MCP specification holds the authoritative requirements.